Spending less on a model is often assumed to mean accepting worse results, but Anthropic says it has found that many Claude Platform applications can avoid that trade-off. Its three recommended fixes are raising the prompt cache hit rate as far as possible, stripping anti-patterns out of prompts during an upgrade to frontier Claude models, and matching effort to the task. The advice is built into the claude-api skill for Claude Code, and Lance Martin described it on September 8, 2026, in "Reducing cost and improving performance with Claude Platform".